An injection volume of 10 µL, a wavelength of 254 nm and a flow rate of 1.0 mL/min are all configurable instrument parameters that affect measurement. The Field Classification Guide of Anthropic's bio-research plugin (instrument-data-to-allotrope skill) maps them to the Allotrope Simple Model (ASM) fields `sample-volume-setting`, `detector-wavelength-setting` and `flow-rate`. It treats `compartment-temperature`, `exposure-duration-setting`, `detector-gain-setting` and `illumination-setting` the same way. By the guide's rule, such settings go in the `device-control-aggregate-document`.